`HttpResponseFor<Message>`, from the package `com.anthropic.core.http`, is what the Anthropic Java SDK returns when a message is created as a raw response. You obtain one by placing `withRawResponse()` ahead of the method call. The object has a `requestId()` method whose return type is `Optional<String>`.

```java
import com.anthropic.core.http.HttpResponseFor;
import com.anthropic.models.messages.Message;
import java.util.Optional;

HttpResponseFor<Message> raw = client.messages().withRawResponse().create(params);
Optional<String> requestId = raw.requestId();
```

The variables `client` and `params` hold an `AnthropicClient` and a `MessageCreateParams`.